DXC Technology's Assure platform records every action, whether a person or an agent takes it. Bill Pieroni of DXC said the record covers who decided, on what basis and at what moment, and Anthropic's case study says a regulator can reconstruct any decision end to end. The Claude-powered agents work inside set authority levels. Humans own the checkpoints on calls that carry material, legal or financial weight.